**Four Customer Deployments of Claude, by Industry**

Anthropic's Claude Resources page, which collects articles, sessions and customer stories on claude.com, describes companies in several industries that have built on Claude. Four examples show how different the assigned work can be.

In healthcare, Curative is building a national provider network with agents on Claude. The Claude Resources page reports that Curative's deal-making agent negotiates more than 2,000 provider contracts a week. The agent's work in this case is negotiation, and its output is counted in contracts.

Three other healthcare organizations, Insight Health, Tennr, and Medallion, are grouped together in a story about Anthropic's product Claude Tag. They are using it to build human-agent teams, meaning teams whose members include both people and agents.

The legal example is ABC Legal, whose story is titled "How ABC Legal turned every employee into a builder with Claude Managed Agents." According to the Claude Resources page, the company used Claude Managed Agents to move its AI adoption from scattered experiments to a governed fleet of specialized agents. The change described there is organizational, because it concerns how many agents are run and governed across one company.

Retail supplies a use that faces consumers. J.Crew's Style Advisor relies on Claude to give customers a more personalized way to shop online, and it presents complete looks instead of individual products.

Each story attaches a different name to the work. Curative's refers to agents on Claude, the three healthcare organizations use Claude Tag, ABC Legal used Claude Managed Agents, and J.Crew offers Style Advisor.